**Two models, two traffic patterns, one request form**

A real estate listing generator calls two Claude models through Claude Models on Google Cloud (Anthropic managed), the Anthropic-run Claude API reached through a Google Cloud project. One model gets far more traffic. Filling in the Claude Console's **Request higher limits** form, the developer is about to paste daily token totals from a dashboard.

Those are the wrong figures. **Peak tokens per minute** takes peak per-minute **Input** and **Output** values, not daily totals. **Input** should also exclude tokens read from the cache, since for most models those don't count toward input-token limits.

The numbers entered apply to each model chosen under **Which models?**. Because this app's two models need different numbers, the developer adds the differing figures in the next field, **What are you building, and why do you need higher limits?**. Rough estimates are fine.